**`import` declarations in a Claude Code mod**

`import` declarations at the top of the file are how a Claude Code mod (v2.1.287 or later) brings in its other files:

```javascript
import { name } from './file.js'
```

Every file in the mod must be an ES module, so `require` is not used. A dynamic `import()` is rejected with the message `a dynamic import(); a hooks module imports its own files with an import declaration`. The hooks module in that message is the mod's JavaScript or TypeScript entry file.